**Who said what about Claude Opus 4.6: four early testers**

These assessments come from customers who used Claude Opus 4.6 before its public launch, as reported by Anthropic on February 9, 2026. Each one is the speaker's own judgment.

**Garrett Serviss, VP of Marketing, bolt.new, on reasoning.** Serviss said the model diagnosed on the first try bugs that bolt.new had failed to fix across five-plus attempts with previous models. His conclusion was that "The jump in reasoning depth is real."

**Ben Lafferty, Staff Engineer, Shopify, on collaboration.** "For me, Opus 4.6 is the first model from Anthropic that feels like a true collaborator in my day-to-day work," Lafferty said. He found its instruction following significantly improved, and he added, "The time horizon of tasks that I can hand off to the model continues to grow."

**Alexandre Pesant, engineering lead, Lovable, on limits.** Pesant set Claude Opus 4.6 to max effort on a side project with complicated subway mapping and itinerary logic, a project on which he had hit a wall with previous models. He said it "went further than others." With the model able to use the browser and test on its own inside Lovable, he said, "you can feel a difference in autonomy."

**Fabian Hedin, co-founder, Lovable, on design and autonomy.** Hedin called the model "an uplift in design quality." He continued: "It's more autonomous, which is core to Lovable's values. People should be creating things that matter, not micromanaging AI."